**Shape of the `user.tool_confirmation` event**

`user.tool_confirmation` is the client event that settles a paused tool call in Claude Managed Agents (beta, `anthropic-beta: managed-agents-2026-04-01`). A call is paused when its tool-use event shows `"evaluated_permission": "ask"`. The confirmation's `tool_use_id` field holds the `id` of that tool-use event, and its `result` field is either `allow` or `deny`:

```json
{
  "type": "user.tool_confirmation",
  "tool_use_id": "sevt_abc123",
  "result": "allow"
}
```

The choice should come from a person or from a rule the developer wrote. When the run is unattended, the answer should be `deny`.